A student writing her first Model Context Protocol (MCP) client wants a template for a call that asks the server to keep her posted while it works. The MCP specification, version 2026-07-28, handles this with a `progressToken`, a client-chosen identifier placed in the request's `_meta`. The shape is:

```json
{
  "jsonrpc": "2.0",
  "id": 1,
  "method": "some_method",
  "params": {
    "_meta": {
      "progressToken": "abc123"
    }
  }
}
```

She should not send this exactly as written, because it is shortened. It shows only the token and leaves out the `_meta` request metadata: `io.modelcontextprotocol/protocolVersion`, `io.modelcontextprotocol/clientInfo` and `io.modelcontextprotocol/clientCapabilities`. Every request MUST include the required `_meta` fields, and asking for progress does not lift that obligation. In her real client, `progressToken` goes into the same `_meta` object next to those required fields, and `some_method` is replaced by the method she is calling.